A product manager hands Claude a task in a Slack channel, realizes she described the wrong report, and can't tell whether Claude is still busy or how to halt it. Later a contractor joins as a guest and Claude responds differently.

Changes to Claude Tag in the Claude Code 2.1.280 release (September 22, 2026) addressed both moments. Claude's threads in channels gained Slack's native Working indicator, Stop button and thread title. The indicator stays up until Claude finishes, and Stop interrupts the task, so she can press Stop and send the corrected request.

That release also added a short notice in the channel when a guest joining, or the last guest leaving, changes how Claude responds there. The notice applies under a Restrict or Channel only guest setting.